Four things shape how Claude puts a K-12 lesson together: curriculum branching, grade-band structure, section structure and non-negotiables. All four are spelled out in the build section of a reference file written for the lesson's subject, whether math, ELA, science or social studies. One limit applies throughout, a copyright guardrail that bars copying a curriculum's student-facing text word for word. The instruction to follow that file within that limit is Step 3, titled Build the lesson, in the `k12-lesson-plan-creation` skill from Anthropic's anthropics/k12-teacher-skills repository.